An operations lead at a small design agency records most client calls with MeetGeek and wonders whether Claude can be connected to that meeting material. Browsing the Claude marketplace, she finds an entry named MeetGeek. It is listed as an MCP server, a piece of software that offers Claude a set of tools for working with an outside service, and its stated purpose is MeetGeek API integration. The listing's one-line description reads: "MCP server for MeetGeek API integration, providing tools to manage meetings, transcripts, highlights, and insights." Those four areas match what she wants to reach: the meetings themselves, what was said in them, the highlights and the insights. The marketplace page carries an "Add to Claude" link for the MeetGeek server.